# Troubleshooting shared finance work and scheduled runs in Claude

**A teammate can't open the commentary I made in Claude Docs.**
Claude Docs lets a team share and edit a draft directly in Claude, but a doc is unavailable to other people until you share it. Click **Share** and give the person access. Slides and dashboards made in Claude follow the same sharing steps.

**I shared a dashboard, and a colleague can't load the ledger numbers.**
Check whether that colleague has connected the ledger. A connector gives Claude access to a tool through a person's own account, and a shared dashboard by default pulls its data through the connections of each individual viewer. Your connection doesn't cover them under that default, so each viewer needs the ledger connected too.

**I described a recurring task, but Claude offered no schedule.**
The usual flow for a scheduled task is to say what it should do and how often, review Claude's proposal, and click **Schedule**. When no proposal comes, create the task from the **Scheduled** page: click **New task**, then **Create with Claude**. Keep in mind that these tasks run when no one is watching, and Claude's safety guidance says not to schedule ones that access sensitive files.

**A scheduled run seems stuck, or it finished without using one of my tools.**
Both outcomes can have one cause: a connector tool needed your approval during the run. In that case, the run may wait until you respond, or it may finish without the tool. Compare the draft with its export before you pass it on.